**Worked example: counting participant-minutes for a Zoom Video SDK session**

This example follows the minutes-calculation guide in the Zoom plugin (anthropics/knowledge-work-plugins). The guide defines the Video SDK billing unit, the participant-minute, as the sum of every participant's session duration.

*The even case.* Four people stay for the whole of a 30-minute session. The guide's own result is 120 participant-minutes.

*The uneven case.* Suppose three people stay 30 minutes and a fourth stays 12.5 minutes. The guide fetches the list from `GET https://api.zoom.us/v2/videosdk/sessions/{sessionId}/participants` with `page_size: 300` and converts each entry using JavaScript Date objects:

```javascript
const joinTime = new Date(p.join_time);
const leaveTime = new Date(p.leave_time);
const durationMinutes = (leaveTime - joinTime) / 1000 / 60;
```

Each value is rounded to two decimals with `Math.round(durationMinutes * 100) / 100`, and the values are then summed: 30 + 30 + 30 + 12.5 = 102.5 participant-minutes.

*The missing leave time.* The guide's webhook-based method can reach a `session.ended` event while someone has no recorded departure. It assigns the session's `end_time` as that person's leave time. A participant who joined 10 minutes into the 30-minute session and has no leave time recorded counts for 20 minutes. After totaling, the handler saves a usage record and drops the session from its active sessions.

*The Meeting SDK contrast.* This per-person arithmetic does not carry over. The guide's billing table lists host minutes for Meeting SDK, calculated from meeting duration rather than participant count.